A custom hint about display order seems harmless, yet this schema gets a 400 error naming `x-order` when it reaches Claude structured outputs:

```json
{ "type": "string", "x-order": 2 }
```

OpenAPI's `nullable` fails the same way. To find the origin, look at ArkType's `.configure()`, Zod's `.meta()`, Pydantic's `json_schema_extra`, or any MCP server schema sent as a tool with `strict: true`. Most nonstandard keywords, meaning those that aren't part of JSON Schema, are rejected like this. Claude 5.5 and earlier models differ in some rules and limits.